**I'm the Owner of our Claude Team plan and every Standard seat is taken. Do I have to go buy a seat somewhere else before adding our new hire?**

You don't have to make a separate trip. Seats can be bought during the process of adding a member: choose a seat type, and if every seat of that type is already assigned, you'll get a prompt to purchase one. Buying seats is limited to Owners and Primary Owners, which covers you. One limit to know about is that the seat type selector lists only the types your plan already owns. A plan that holds only Standard seats won't offer Premium in that selector.